A team lead at an engineering firm opens a usage report and sees opaque IDs where document names should be. The developer behind the report has been keeping a hand-typed spreadsheet that maps IDs to names. The Compliance API offers a direct lookup.

Entries in its Activity Feed about a file, project document or artifact omit the name or title. To get one, pass the activity's `claude_file_*`, `claude_proj_doc_*` or `claude_artifact_version_*` ID to the matching Compliance API metadata endpoint. The call needs a Compliance Access Key with the `read:compliance_user_data` scope, which is separate from the `read:compliance_activities` scope required to read the feed.

Two situations rule the lookup out: the file, document or artifact has been deleted, or the activity carries no such ID. The report needs a placeholder for those rows.